Each `char_location` entry in a text block's `citations` array points to a passage of a text document that Claude's web fetch tool retrieved. `document_index` and `document_title` say which document is meant, `start_char_index` and `end_char_index` mark the passage, and `cited_text` quotes it. These entries depend on `"citations": {"enabled": true}` in the Claude API tool definition.

```json
{
  "type": "char_location",
  "document_index": 0,
  "document_title": "Article Title",
  "start_char_index": 1234,
  "end_char_index": 1456,
  "cited_text": "Artificial intelligence is poised to revolutionize healthcare delivery..."
}
```